During lunchtime rushes, a food-truck ordering bot occasionally sees "too many requests" and server errors from the Claude API. Its developer starts writing a loop that sleeps and tries again.

The loop is unnecessary, because the Anthropic SDKs already retry 429 and 5xx errors automatically with exponential backoff, meaning longer waits between attempts. The default is `max_retries=2`. When the bot needs more attempts, or fewer, the developer sets `max_retries` to a different number instead of building retry logic by hand.

One kind of 429 does not clear with retries. When the usage tier's monthly spend cap is reached, the response has no `retry-after` header and retries fail until access resumes. On the Messages API that case shows `enforced_spend_limit_reached` in `error.details.error_code`, and raising `max_retries` will not get past it.